**Q: If a machine has local managed settings for Claude Code and also follows our Enterprise Admin Console, does the console simply override everything?**

A: No, the result differs by kind of setting. On a computer whose managed settings name your organization, as with `forceLoginOrgUUID`, and while a developer is signed in:

- The console's connection replaces the computer's connection.
- Some managed settings stop applying.
- The computer's restrictions and allow rules apply together with your console settings.
- The computer's default permission mode stays in effect.

Review these changes before you add your organization's ID to the managed settings. Fix any conflicts between the two, and move the managed settings that stop applying into the console.